Smart reports are a Claude Enterprise feature, generally available as of October 28, 2026, that surfaces what a team gets done with Claude and what that work costs. According to Anthropic, the reports show the ambitious work teams are doing and how Claude made it possible. They then show how to turn that work into repeatable workflows, so that the rest of the organization can do it too.